# How to send a desktop notification from a Claude Code hook

Terminals can raise desktop notifications when they receive certain escape sequences. A Claude Code hook can't write one to `/dev/tty`, because hooks have no controlling terminal. The hook returns the sequence in the `terminalSequence` field of its JSON output, and Claude Code emits it over its own terminal write path, which is race-free and also works on Windows, where `/dev/tty` doesn't exist.

**1. Pick an allowlisted sequence.** The field takes one or more of these, each terminated with BEL or ST:

| Sequence | Use |
| :- | :- |
| OSC `0`, `1`, `2` | Window and icon titles |
| OSC `9` | iTerm2, ConEmu, Windows Terminal, WezTerm notifications; `9;4` taskbar progress |
| OSC `99` | Kitty notifications |
| OSC `777` | urxvt, Ghostty, Warp notifications |
| Bare BEL | Bell |

Anything else causes the field to be ignored.

**2. Finish the tmux or GNU screen setup first**, if you use either.

**3. Write the `Notification` hook.** This Bash script targets OSC `777` terminals such as Ghostty or Warp:

```bash
#!/bin/bash
# Notification hook: ping the desktop when Claude Code needs attention.
input=$(cat)
title="Claude Code"
body=$(jq -r '.message // "Needs your attention"' <<<"$input")
seq=$(printf '\033]777;notify;%s;%s\007' "$title" "$body")
jq -nc --arg seq "$seq" '{terminalSequence: $seq}'
```

The final `jq -nc --arg` call builds the JSON and escapes quotes, backslashes, and newlines in the message.

**4. Keep the hook in the foreground.** Leave `async` and `asyncRewake` off.

**5. Test interactively.** The sequence is written only in an interactive session while the interface is open; `-p` mode and the Agent SDK ignore it. `Notification` and `StopFailure` discard `systemMessage` and `continue`, yet `terminalSequence` still works on them.